On a colleague's list of recent takeovers, a private equity partner sees one deal priced at a low multiple and another at a high one, with no word on what either figure was measured against. She cannot tell whether the two numbers are comparable.

The competitive-analysis skill of the Market Researcher plugin, in Anthropic's anthropics/financial-services repository, addresses this in its schemas reference, references/schemas.md. Below the M&A transaction table template, it tells Claude to state the methodology of each deal multiple:

```
State multiple methodology: "X.Xx EV/Revenue" or "X.Xx EV/EBITDA"
```

EV is enterprise value, and EBITDA is earnings before interest, taxes, depreciation and amortization. A multiple written as "X.Xx EV/Revenue" is measured against revenue, and one written as "X.Xx EV/EBITDA" is measured against EBITDA. With the label attached, the partner can see which basis each deal uses.